**How does the Claude Code Migration Kit decide which files get ported first, and what happens with circular dependencies?**

Its dependency-map prompt has the script compute both answers from the graph, and it specifies "in the script, not by judgment." The migration order is topological: files with no in-repo dependencies come first, and the order works upward from there. The script also computes the graph's strongly connected components, which are groups of files that can all reach one another through dependency edges. Any component bigger than one file is what the prompt calls a cycle, and each cycle migrates as a single batch.